**Editing versus composing an avatar image in the QuickDesign skill**

The QuickDesign skill ships in the quickdesign plugin in the GitHub repository anthropics/claude-plugins-community. One of its reference rules is titled "Edit the avatar, don't regenerate it". An avatar here is a picture of a person that the user supplies, such as a selfie, a lifestyle photo or a portrait. When the setting stays the same, the rule tells Claude to prompt the image-edit model to modify that picture rather than compose a fresh frame.

The rule rests on how the skill says `nano-banana-2` (Gemini Flash Image) responds to two kinds of wording. A compose-style prompt reads like "Compose a vertical 9:16 UGC selfie frame using two references...". Given that instruction, the model renders a new image inspired by the references. The person remains recognizable, because identity is preserved, but the original lighting, grain and lo-fi authenticity are gone, and the result feels polished and synthetic.

An edit-style prompt reads like "Edit @Image1: add a sneaker held in her right hand. Keep everything else identical.", where `@Image1` refers to the avatar. Wording of this kind nudges `nano-banana-2` toward changing the original pixels in place and touching only the requested region. The lighting, grain, color cast, slight blur and "phone selfie" quality carry through, so the output looks as if the user had edited their own photo.

The difference matters most for UGC (user-generated content) ads whose appeal is real-creator authenticity. For those ads the skill states that edit-style is the correct default, and it calls compose-style "the regression".